**Q: Need a cost figure for an eval of my Claude app. Estimate tokens per case, multiply by price, done?**

The multiplication is fine, but the guessed token count is the weak part. Token guesses are routinely off by 3-10×, so a budget built on them can miss by as much as an order of magnitude. Ground the estimate in at least one measured run: send real eval inputs through the app, look at the token consumption reported in `usage`, and build your figure from that. An eval here means running your application over a set of example inputs and grading the outputs, so the measured run should go through that same application.